# Troubleshooting Thinking in the Claude Java SDK

**Symptom: the thinking text prints as an empty string.**
On Opus 4.7+, Sonnet 5+, Fable 5/5.1/5.2 and Mythos 5/5.1/5.2, thinking text is omitted unless the request opts in. Add a display setting to the adaptive config:

```java
.thinking(ThinkingConfigAdaptive.builder().display(ThinkingConfigAdaptive.Display.SUMMARIZED).build())
```

**Symptom: `asThinking()` throws.**
A response is a series of `ContentBlock` values of different variants, and `asThinking()` unwraps only thinking blocks. Calling it on a text block raises an exception. Guard it with `isThinking()`, or switch to the accessors that return `Optional<T>`, where `client` is an `AnthropicClient` and `params` is the request:

```java
for (ContentBlock block : client.messages().create(params).content()) {
    block.thinking().ifPresent(t -> System.out.println(t.thinking()));
    block.text().ifPresent(t -> System.out.println(t.text()));
}
```

Those optionals also work with `.stream().flatMap(...)` when you collect blocks in a pipeline.

**Symptom: Claude Opus 5 returns a 400 when thinking is disabled.**
Check the effort level in `OutputConfig`. Claude Opus 5 takes `ThinkingConfigDisabled` only when effort is `HIGH` or lower. Combined with `XHIGH` or `MAX`, it is refused. Either reduce effort or stop disabling thinking.

**Symptom: a thinking budget on a pre-4.6 model is out of range.**
Older models enable thinking with `.thinking(ThinkingConfigEnabled.builder().budgetTokens(N).build())`. The floor for `N` is 1024, and `N` has to be strictly less than `maxTokens`. Raise a budget that falls under the floor. When the budget equals or exceeds `maxTokens`, shrink the budget or increase `maxTokens`.